Delete RBAC Group, the Claude API's beta endpoint for removing an RBAC Group in a Claude Enterprise organization, answers a successful request with HTTP status 200 and a short JSON body. An example body:

```json
{
  "id": "rbac_group_012rppKaSVsmTo6NqRDXQXNF",
  "rbac_group_id": "rbac_group_012rppKaSVsmTo6NqRDXQXNF",
  "type": "rbac_group_deleted"
}
```

In this example the fields `id` and `rbac_group_id` hold the same group ID, and `type` has the value `"rbac_group_deleted"`.